Priya runs IT for a freight company whose staff use the Claude for Microsoft 365 add-in through an LLM gateway. Her bootstrap endpoint, the service the add-in calls for configuration, returns a `skills` array of admin-provisioned skills. Dispatchers report that some of those skills fail to load, and she can't tell whether her file server is slow or rejecting requests.

Her OpenTelemetry collector separates the two cases. For each skill that fails to load, the add-in sends the warning log record `Bootstrap skill failed to load`, which has a `reason` field but doesn't name the skill. A `reason` of `TimeoutError` or `AbortError` means the download took more than 15 seconds. A `reason` of `http_error` means the file's server returned an error status, and the record's `http_status` holds that status. Earlier add-in versions put the error's text in `reason` instead of these values.